Support agents at an event-ticketing copy generator use an internal panel to cut an organizer's link to Claude billing. The panel shows a green check on any successful HTTP status, even after an agent pasted a mistyped ID.

The Claude Platform OAuth (beta) revocation endpoint, `https://auth.claude.com/v1/oauth/revoke`, answers with HTTP 200 and lists the connections that the request ended:

```json
{
  "revoked_connection_ids": ["ocon_01HV9Z"]
}
```

The list can be empty, and the response doesn't say why. That happens when the token or ID is unknown or belongs to another app, when the connection has already ended, or when the request ended a token but no connection.

The panel should read `revoked_connection_ids` instead of the status alone. An ID in the list confirms that this request ended that connection. An empty list deserves a neutral message such as "No connection was ended by this request."